Task Manager for GoHighLevel, a Claude marketplace plugin, includes seven skills, each with a description of what it does and when to use it. They are add-tasks, complete-tasks, find-tasks, more-gohighlevel-tools, move-tasks, plan-my-day and project-boards. Most of them deal with GoHighLevel tasks, project-boards works with GoHighLevel Project Management, and more-gohighlevel-tools handles the parts of GoHighLevel other than tasks.